**Q: We're about to release our first agent and I'm torn between switching it on for everything and easing in. What options does Anthropic's playbook give, and if we ease in, where do we start?**

Step 12 (Plan the rollout) of the agent playbook from Anthropic's forward deployed engineering team gives three choices: roll the agent out all at once, roll it out for certain case types first, or run a time-boxed pilot. The team has to decide among them.

For a phased rollout, begin with the case types where the agent did best in production shadow mode, then widen the scope. Production shadow mode is the earlier step in which the agent runs on live cases alongside the current process without anyone acting on its outputs.